A cardiologist planning a trial measures success as the mean change in systolic blood pressure at six months. Her participants start at different pressures, and she wants the comparison between arms to account for that.

This is a continuous endpoint. For a continuous primary efficacy endpoint, the clinical-trial-protocol skill in Anthropic's anthropics/healthcare repository specifies ANCOVA (analysis of covariance) in protocol subsection 9.4.2:

```
Y = Treatment + Baseline_Value + Age + Sex + [Stratification_Factors] + Error
```

The `Baseline_Value` term handles the differing starting points, alongside age, sex and any stratification factors, which are the skill's pre-specified covariates. The results to report are least squares means, the treatment effect as a difference, a 95% confidence interval, a two-sided p-value and the effect size. The analysis population is Intent-to-Treat (all randomized participants), or modified Intent-to-Treat if specified.